A mobile developer has three notes she wants Claude Code to feed Claude automatically: the current branch once at the beginning, the latest CI result with each request she types, and the right test command after each edit. She can't tell which hook event suits which note.

Hooks are handlers that Claude Code runs at lifecycle events, and the `additionalContext` string they return lands in a place set by the event:

- `SessionStart` and `SubagentStart` put it at the start of the conversation, ahead of the first prompt.
- `UserPromptSubmit` and `UserPromptExpansion` put it alongside the submitted prompt.
- `PreToolUse`, `PostToolUse`, `PostToolUseFailure` and `PostToolBatch` put it next to the tool result.

So the branch fits `SessionStart`, the CI result fits `UserPromptSubmit`, and the test command fits `PostToolUse`.